**Checking my understanding: in the Zoom Windows Meeting SDK, a threaded reply is a normal send with a thread ID added to the builder?**

That matches how the Windows chat example in the partner-built Zoom plugin, from Anthropic's knowledge-work-plugins repository, does it. The reply goes through the same `IChatMsgInfoBuilder` message builder as any other message, with one extra call, `SetThreadId(threadId)`, that identifies the existing thread. The example sets it alongside `SetReceiver(0)` and `SetMessageType(SDKChatMessageType_To_All)`, then calls `Build()` and hands the result to `SendChatMsgTo` on the `IMeetingChatController`.

```cpp
builder->SetContent(message);
builder->SetReceiver(0);
builder->SetMessageType(SDKChatMessageType_To_All);
builder->SetThreadId(threadId);  // Reply to existing thread

IChatMsgInfo* msgInfo = builder->Build();
if (msgInfo) {
    g_chatController->SendChatMsgTo(msgInfo);
}
```